A member of a Claude Enterprise organization does not have to be an Owner or Primary Owner to set a maximum session length. A custom role also qualifies, provided its Identity & Access permission is set to "Can manage." In a Console account, the person needs to be an Admin. These are the roles that can configure session security settings, where the duration control is labeled Shortened session length.